**Checking which central configuration each laptop picked up**

An IT administrator, Grace, pushed a new organization-wide Claude Code configuration and has been messaging developers one by one to ask whether it arrived. She tried adding a logging switch to a repository's project settings, and nothing changed.

Claude Code's OpenTelemetry export emits managed settings resolved events, and `OTEL_LOG_MANAGED_SETTINGS=1` adds two things to them: the redacted managed settings, and a SHA-256 digest of the settings before redaction. Grace can read the settings and compare digests across machines in her backend.

```bash
export CLAUDE_CODE_ENABLE_TELEMETRY=1
export OTEL_LOGS_EXPORTER=otlp
export OTEL_LOG_MANAGED_SETTINGS=1
```

The variable is disabled by default and requires Claude Code v2.1.274 or later. Her first attempt failed because a value in project or local settings doesn't turn it on.